The lookup order of the Anthropic Terraform provider (beta) is the sequence that decides which credential gets used. In it, the environment variables `ANTHROPIC_API_KEY` and `ANTHROPIC_AUTH_TOKEN` both rank above the profile, the named configuration file that `ant auth login` saves. Either one alone is enough to override the login. To have the provider use the profile, remove whichever variable your shell exports:

```bash
unset ANTHROPIC_API_KEY
unset ANTHROPIC_AUTH_TOKEN
```